"Cloud Recording (Video SDK vs Meetings)" is a short note in the Zoom plugin for Claude, a partner-built plugin kept in Anthropic's knowledge-work-plugins GitHub repository under `partner-built/zoom-plugin`. The file sits with the Video SDK Linux examples at `skills/video-sdk/linux/examples/cloud-recording.md`. Its first point concerns Zoom Meetings: cloud recordings of a Meeting are managed through the Meeting product settings and through REST APIs. The note lists this as something to clarify with customers.